**My git is set to German. Am I right that errors from the git commands Claude Code runs on its own come out in English anyway?**

You are right, starting with Claude Code 2.1.309. The change concerns many of the git commands that Claude Code runs for itself. On every platform, errors from those commands show in English even when git is set to another language, German included.

The same release also made many of those git commands faster on Windows. The speed improvement is specific to Windows, whereas the English error messages apply on all platforms.